A junior developer named Aiko, new to a university's IT group, has to turn on a federation rule for a workspace and is unsure how to fill in the two identifiers. Should she paste both by hand, or can one come from elsewhere in the configuration?

The documented example for the `anthropic_federation_rule_workspace` resource, part of the public beta Anthropic Terraform provider (`anthropics/anthropic`), uses one approach for each:

```terraform
resource "anthropic_federation_rule_workspace" "example_federation_rule_workspace" {
  federation_rule_id = anthropic_federation_rule.example_federation_rule.id
  workspace_id       = "wrkspc_01AbCdEfGhJkLmNpQrStUvWx"
}
```

Here `federation_rule_id` refers to the ID of another resource, `anthropic_federation_rule.example_federation_rule.id`. The `workspace_id` argument is a string literal holding a tagged workspace ID with the `wrkspc_` prefix. That value is a placeholder, so Aiko swaps in the tagged ID of her own workspace.